**Loading and watching a cloud environment's setup script**

To bring an existing file in as a cloud environment's setup script, a Claude Code cloud sessions user clicks Choose file. What the script prints can be read in a scrolling box inside the session start checklist. Network access, the setup script and environment variables each open from a row in the cloud environment dialog, which previously listed all editors together. These three changes date from Claude Code 2.1.310.